**What hybrid search combines**

Hybrid search brings two strengths together in a retrieval-augmented generation (RAG) pipeline. Semantic search contributes contextual understanding, because it matches by meaning. Lexical search with the BM25 algorithm contributes precision, because it matches exact terms. Anthropic's Claude with Google Cloud's Vertex AI course gets both by merging the results of the two search systems.